**Does server-side fallback need a non-streaming call?**

*Claude API, `fallbacks` field: streaming OK, or non-streaming only?*

Both modes work. Server-side fallback is the beta feature that lets the API retry a request on another model after a safety classifier refuses it, and you can use it on streamed and non-streamed requests alike.

Streaming adds a few details. Every attempt's `max_tokens` caps only that attempt's output, so the stream as a whole can exceed it. With structured outputs, a refusal partway through a stream can leave unfinished JSON ahead of the `fallback` block, so take the last `text` block. The tool runner works with `fallbacks` when not streaming, but a tool runner stream can fail after a fallback.